A freelance translator has spent a year working through terminology questions with Claude on a Pro plan. She has started copying her conversations into a text file one at a time so that she has them on her own drive, and after twenty chats she is tired of it.

Claude has a data export for this purpose. It gives her a downloadable copy of her conversation data together with the user data for her account. Data exports are open to individual Claude users on four plans: Free, Pro, Max, and Ultra. Her Pro subscription qualifies, and a Free account would qualify too. She starts the export from Settings > Privacy in the Claude web app or Claude Desktop by clicking "Export data", and a download link then arrives by email.